**Data sources only read things, so they can't add anything to state, can they?** *A pull request adds `anthropic_organization_users` to our Anthropic Terraform config, and I waved it through on that theory.*

That theory doesn't hold here. Once a configuration uses the `anthropic_organization_users` data source, or the singular `anthropic_organization_user`, members' names, emails and roles are recorded in Terraform state, which is plain text. Those member details are in state because of the data source.

State for organization resources contains no secrets. It does reveal which people and which service accounts can act in your organization, so after that pull request is applied, anyone who can read the state can see the member details that the data source returned.